A new vendor in an integration may receive a category of data that was not shared before, which makes the data flowing to it the thing to ask about. A tool described as merely internal still handles personal data, so whose data it touches is the question. A claim that the company already does something similar usually conceals the issue in the difference, so the question becomes what has actually changed. Anthropic's `is-this-a-problem` skill, in the product-legal plugin of anthropics/claude-for-legal, includes all three in its trap table.